Customer-owned storage for the Enterprise Frontier Safeguards (EFS) beta on Claude Platform is set up in two stages. The customer creates the bucket, its key, and its roles, then connects them in the Claude Console. The Admin API can also register, activate, and attach the bucket. Even with the Admin API, the setup file comes from the Claude Console.